Before she writes any configuration, a solutions architect named Inés wants an inventory of everything she can control about how a client's agent retrieves web pages.

The client's agent is managed with the Anthropic Terraform provider (public beta) as an `anthropic_beta_bedrock_agent`, a Managed Agents agent on Amazon Bedrock. Web retrieval is configured in `tools.agent_toolset_20260401.configs.web_fetch`, which has six attributes, none of them required:

- `allowed_domains`: hosts the tool is limited to.
- `blocked_domains`: hosts it never fetches; this cannot be combined with `allowed_domains`.
- `enabled`: whether the tool is available to Claude, overriding `default_config`.
- `max_content_tokens`: the per-call cap on fetched text put in context.
- `permission_policy`: whether calls are auto-approved or need confirmation.
- `url_sources`: which sources contribute URLs that may be fetched.

```terraform
configs = [{
  web_fetch = {
    enabled            = true
    allowed_domains    = ["docs.example.com"]
    max_content_tokens = 20000
  }
}]
```